**Model access in every region a Bedrock profile uses**

Having Claude model access in a single AWS region is not always enough on Amazon Bedrock. Certain models are served automatically through a cross-region inference profile, and for those models access has to be both requested and granted in all of the regions that the profile covers. This requirement appears in the README of the Claude Code Base Action, `anthropics/claude-code-base-action`, which runs Claude Code in GitHub Actions and supports Bedrock as one of its providers.